**The bucket name I picked turned out to be taken. Can I change the name and rerun Terraform in the same folder?**

Start fresh instead. For customer-owned storage in Enterprise Frontier Safeguards (beta) on Google Cloud Storage, delete the storage destination, which is the Claude Console's name for Anthropic's record of your bucket (an External Storage in the Admin API). Then redo the create-and-test steps with a new bucket name and a new empty folder. The key and roles from the first apply stay in your project.

The same procedure applies when **Test setup** or the activate request reports that another organization has used the bucket. In that case the first apply's bucket remains where it is, along with its key and roles.